**Q: Beyond the product itself, how do Artemis's own engineers use Claude to build things?**

According to Anthropic's case study, 100% of the engineers at the cybersecurity startup Artemis work with Claude Code as a core part of their development workflow. The team also has over 300 custom Claude skills that encode its operational playbook, ranging from creating new detectors to managing infrastructure and reviewing code. Internal tools become product features, and the case study describes the skills as creating a flywheel between engineering velocity and product capability. In its words, "The engineering team ships faster the more it builds."